**Deciding whether Claude Tag fits your team**

Three questions settle whether Claude Tag is the right product for a given need.

*Does the work happen in Slack?* Claude Tag is an integration for Slack, and what it does is put Claude in your team's Slack channels. When the request is something like "we want to hand Claude tasks from the channels we use every day," Claude Tag is the product that matches.

*Which plan is the organization on?* Team and Enterprise are the plans on which Claude Tag is available. Check this early, because an organization on either of them can go ahead, and those two are the plans to look for before any setup is planned.

*Is a shared identity the arrangement you want?* With Claude Tag, `@Claude` acts in Slack as one identity shared by the organization, and admins decide how its access is configured. That suits a team that wants a common `@Claude` whose access is set by administrators. It also means an admin has a part to play in the rollout, so it makes sense to involve one from the start.

If all three answers point toward Claude Tag, there are two places to go next. The product page at https://claude.com/product/tag presents Claude Tag itself. The Claude Tag documentation, which covers setting the integration up and using it, is published on claude.com.